**Is there a `/beta/` segment in the URL when `ant` lists agents?**

*Since the command is `beta:agents list`, I figured the path must be something like `/beta/agents`, maybe on a separate beta host.*

Neither guess is right. A trace from `ant --debug beta:agents list` shows a GET request to `/v1/agents` on `api.anthropic.com`:

```text
GET /v1/agents HTTP/1.1
Host: api.anthropic.com
Anthropic-Beta: managed-agents-2026-04-01
```

The `beta:` prefix is a namespace in the `ant` CLI for resources that are in beta, including agents, sessions, deployments and environments. In the HTTP request, the beta status shows up in the `Anthropic-Beta` header, which the CLI sends automatically for commands in that namespace. The global `--base-url` flag overrides the API base URL if you need a different one.